Two files with recent timestamps sit in a folder on a print shop's server, and the developer who maintains Claude's job-quoting tools has been guessing from the dates that they belong together.

OpenSSL 3 can settle it. The server is the first host of a Claude Enterprise MCP tunnel on Docker Compose, and setup added a new certificate authority (CA) because the stored one was lost. From the install's deployment directory, run:

```bash
sudo openssl verify -no-CApath -no-CAstore -CAfile data/ca.crt data/tls.crt
```

Here `data/ca.crt` is the stored CA and `data/tls.crt` is the proxy's stored server certificate. The command tests whether the first signed the second. If it prints `OK`, the switch to the added CA continues. Any other result stops the switch, and nothing is revoked. A research preview tunnel must be on release 3.0.0 or later for this procedure.